`/anthropic/v1/messages` is the path at which Amazon Bedrock's `bedrock-mantle` endpoint serves Claude through the Messages API. The offering behind that path is called Claude in Amazon Bedrock. It uses the Messages API shape that developers already use with the Claude API. Three things are AWS-native on this endpoint: the way callers authenticate, the way usage is billed, and the security boundary around the service.